An MCP (Model Context Protocol) task that is waiting on an elicitation or sampling response sits in the `input_required` status, and it can still be cancelled there. The party running the task is then advised to disregard whatever responses are still pending for the associated requests. More generally, the party that started a task is allowed to cancel it at any point during execution, using `notifications/cancelled`. This behavior is set out in SEP-1686, a 2025-10-20 proposal preserved as history of the experimental tasks feature shipped in the `2025-11-25` specification.